**The shortcut of one broad role**

Tom is the only technical person at a small online shop. Short on time, he plans to give Claude the same sweeping project-level role that his contractors get and to narrow it later.

For a Claude Tag Google Cloud identity connection, which lets Claude reach Google Cloud through a workload identity pool, that shortcut is unsafe. Google Cloud's basic roles **Owner**, **Editor**, **Admin**, and **Writer** each include two permissions to avoid:

* `iam.serviceAccounts.actAs` lets Claude attach a service account to a workload it can create.
* `aiplatform.customJobs.create` lets Claude run a custom training job.

Code that Claude runs as a service account could obtain a Google credential that works outside Claude. Tom therefore gives none of these four roles to the federated identity, nor to the service account if Claude acts as one, and picks narrower roles that cover only what Claude needs.